**If Claude is driving an app on my computer from the Claude Desktop Code tab, do I have to sit on my hands until it's finished?**

Not necessarily. Computer use, the feature that lets Claude operate your apps, can also run in the background in apps you have approved while you carry on with your own work. Background operation is supported on macOS 15 or later, and on Windows with a Pro, Max or Ultra plan. Note the version gap on the Mac: computer use itself requires only macOS 14 or later, whereas running in the background needs macOS 15 or later. The Claude Desktop app must be running in either case.